Version 1.13.0 of the Claude Python SDK is the minimum for typed dynamic workflows in Claude Managed Agents (beta). The SDK release that adds the feature supplies `BetaManagedAgentsMultiagent20261001Params`, the type for the `multiagent_20261001` block, under that same name in Python and TypeScript. It also has a type for every `workflow_run.*` event. The block it describes is the `multiagent` argument here:

```python
agent = client.beta.agents.create(
    name="Contract Reviewer",
    model="claude-opus-5-6",
    system="You review contracts. When you're asked to review more than a few contracts, start a workflow run that reads them in parallel and combines the findings. Review one or two contracts yourself, without a run.",
    multiagent={"type": "multiagent_20261001", "workflows": {"type": "enabled"}},
)
```